**Publish** is the control that a developer selects on a plugin's page in the developer portal for Anthropic's directory (claude.ai/directory/manage) once the plugin's first version has passed. Passing every check makes a version eligible, but it isn't live until it is published. What follows the selection depends on the publish setting Anthropic applied to the plugin: the first version either goes live or is published by a reviewer. The plugin's GitHub repository must be public for publishing.